A log-analysis agent sends a large batch of tool output to its message thread, and that very request tips the conversation over its size cutoff. The API answers with a summary and stores nothing from the request. The developer wonders whether the tool output must be sent a second time.

It need not be. With threshold compaction on a thread (beta headers `message-threads-2026-08-12` and `compact-2026-01-12`), the summary in the `compaction` block spans the entire conversation. That includes the new messages of the request that reached the trigger, such as the agent's `tool_result` blocks.

Provided the block's `content` is not `null`, the agent starts a new thread whose first message is an `assistant` message with only that block, and omits those results. Thread compaction is offered on the Claude API, Claude Platform on AWS, and Claude in Microsoft Foundry.